Users of Tomás's web app keep getting thrown out at login, and as a junior developer he wants to see how an AI would approach a similar bug. Anthropic's coding solutions page includes an illustrative debugging demo of such a case.

In the demo, Claude first examines three auth-related files: `src/services/authService.js`, `src/components/Login.jsx` and `src/store/authSlice.js`. It runs the login flow and detects the error "401 Unauthorized: Token expired". It lists three root causes: the token refresh mechanism mishandles expired tokens, the refresh token is missing from the request header, and 401 responses get improper error handling.

Claude then updates `authService.js` with proper refresh logic, updates the request interceptor for 401 handling, and tests the fix. The demo's checks show successful login, working token refresh and proper redirection on expired tokens.